Ewan runs a small game studio and wants his agent to receive a bug report the moment a session is opened. He asks what kind of thing he is allowed to hand over at that point.

The beta Claude Managed Agents API for Amazon Bedrock defines this with `BetaManagedAgentsBedrockSessionInitialEventParams`, an event sent to the `session` immediately after it is created on Amazon Bedrock. The type is defined as a single other type:

```
BetaManagedAgentsBedrockSessionInitialEventParams = BetaManagedAgentsBedrockUserMessageEventParams
```

So an initial event takes the form of user message event parameters. Ewan puts his bug report in that form and supplies it in `initial_events` when he calls Create Session, `POST /anthropic/v1/sessions`.